An old PDF of a family cookbook no longer opens properly, and the grandson who inherited it suspects that the file is damaged inside. The pdf skill's REFERENCE.md in Anthropic's anthropics/skills repository lists commands for qpdf, a command-line PDF tool, that address this case.

To attempt to repair a corrupted PDF structure, it lists two commands together:

```bash
qpdf --check input.pdf
qpdf --fix-qdf damaged.pdf repaired.pdf
```

The first takes only the file to check. The second names the damaged file and an output file, `repaired.pdf`. REFERENCE.md describes this as an attempt, so he should not count on getting the cookbook back.

To look more closely at what the file contains, REFERENCE.md lists a command that shows detailed PDF structure for debugging and redirects the output into a text file:

```bash
qpdf --show-all-pages input.pdf > structure.txt
```